Phase 6 of the worked example for job-post-builder, a skill in Anthropic's Small Business plugin, sets out the expected browser flow in DocuSign. Claude navigates to `https://app.docusign.com`, confirms login state and clicks "Start → Send an Envelope". It uploads the offer letter, asks for the candidate's full name and email address, and adds the candidate as Signer, with the user as CC if requested. The example's subject is `Offer of Employment — Senior Product Manager at [Company Name]`. Claude then places Signature and Date Signed fields on the acceptance line.